**An existing `idp_hint` value in your authorization URL**

`idp_hint` gets no value from Claude when your connector's authorization URL already supplies one. In that case Claude leaves out `idp_hint=claude`, and the two options in the beta sign-up dialog box, **Continue with Claude** and **Use a different login**, work the same way. The remedy goes through Anthropic support: tell them that your URL has its own `idp_hint` value.